Marta builds iPhone apps on a Mac and keeps her API references in a desktop documentation browser. When she asks Claude a question about a library, she finds herself switching windows, copying a page, and pasting it into the chat. She wants Claude to read those references itself.

The Claude marketplace lists a plugin called Dash for this. Dash is the macOS API documentation browser, and the plugin of the same name lets Claude search and browse documentation from it. The listing describes the purpose as "Access your Dash documentation library directly from Claude." The library in question is the user's own, so what Claude reaches is the documentation Marta already keeps in Dash. To set it up, she opens the Dash listing at claude.com/marketplace/plugins/dash and uses its "Add to Claude" button.